**`BetaClaudeTagBundleDomainMethod`**

`BetaClaudeTagBundleDomainMethod` is the beta Claude API type that represents an HTTP method for Claude Tag Bundle Domains, the entries by which a Bundle allows or blocks requests to hosts. It is a string with seven possible values, each written in capitals:

```
"GET"
"HEAD"
"POST"
"PUT"
"PATCH"
"DELETE"
"OPTIONS"
```